The Explore page in the Claude apps is a place where people find artifacts that coworkers have shared. An artifact is something made by describing it to Claude, such as a dashboard or a pricing calculator. From Explore, a person can use a shared artifact directly or make their own version of it instead of starting from scratch. Anthropic announced Explore on December 9, 2026, and it launched in beta on web and desktop.